Conversation context in Claude Tag (Claude working in Slack) is what a session can read from the conversation around it: its own thread and its channel. One limit applies when Claude joins late. Mentioning `@Claude` partway into a Slack thread that already exists gives the session a window of that thread's messages instead of the whole thread, and replies from other bots are filtered out. In a long thread, anything critical should be restated in the message that tags Claude.